**Q: New admin here. People keep saying "tag" and "value" about Claude projects as if they're different things. Are they? And can one project carry two cost codes?**

They're the two halves of a project tag, a beta feature on Claude Enterprise plans for tracking spend by code. The tag is the category you report on, like `cost_code` or `client_matter`. The value is the code itself, like `CC-1042`.

A tag holds exactly one value per project, so a single project can't have two values under `cost_code`, and its spend can't be split between them. You can, however, put several different tags on a project, up to 16. One project could carry both a `cost_code` value and a `client_matter` value.